The video-sdk/linux skill, part of the partner-built Zoom plugin in Anthropic's `anthropics/knowledge-work-plugins` repository, gives guidance on developing with the Zoom Video SDK on Linux, including headless bots, raw media capture and injection, and Qt/GTK integration. Its "Document Version" note says that the documentation is based on Zoom Video SDK for Linux v2.x.